**Q: I've worked with aggregate data, and tiny groups can give people away even after names are stripped. How does Anthropic's Clio handle that?**

Clio, Anthropic's system for privacy-preserving usage analysis, does not rely on anonymization alone. When Anthropic uses it for research or for aggregate product-usage analysis, Clio applies multiple privacy safeguards. Two of them are minimum aggregation thresholds and automated verification, and their purpose is to ensure that results reveal no information about individuals or about small groups of customers. So the small-group case you describe is explicitly covered. These safeguards are described for research and aggregate analysis. Anthropic's separate, safety-focused version of Clio produces results that can be linked to individual accounts, with viewing limited to a small number of authorized staff.